**Recording the user profile behind accessed data**

An Access Transparency event on the Claude Compliance API's Activity Feed can identify the user profile under which the accessed or preserved data was created. The beta transparency log, which commits each event as a leaf, can include that ID as a twelfth key beside the 11 required ones. In sorted canonical JSON it lands after `type` and before `workspace_id`. The key is `user_profile_id`, and it is the only optional field of leaf version `0x02`. The required fields of `0x02` are identical to those of version `0x01`, which has no optional field.